Opening a new case from Claude maps to `case_management__create_case`, and fetching one maps to `case_management__get_case`. A comment is added with `case_management__add_case_comment`, and a case task is completed with `case_management__complete_case_task`. For queues and templates there are `case_management__create_queue`, `case_management__create_template` and `case_management__create_template_version`. These are among the Case Management tools of the Taktile connector, which the Claude marketplace lists for users of Taktile, a financial-services decision platform.